To supply a client ID and client secret to an app built on `@zoom/rtms`, the official SDK for receiving Zoom RTMS media, the Zoom plugin's SDK Quickstart uses a `.env` file with two entries. The client ID is assigned to `ZM_RTMS_CLIENT`, and the client secret is assigned to `ZM_RTMS_SECRET`. Placeholder values stand in for the real credentials in the example.

```bash
ZM_RTMS_CLIENT=your_client_id
ZM_RTMS_SECRET=your_client_secret
```